An infrastructure administrator runs the Claude apps gateway for her company. She keeps a calendar reminder for the date when the certificate that the gateway presents to the identity provider runs out. She has also lost hours to log warnings saying an upstream had failed without saying why.

Two logging improvements in Claude Code 2.1.290, released on October 5, 2026, fit her case. First, the Claude apps gateway began to log a warning during the last 30 days before the certificate that it presents to the identity provider expires. Second, when an upstream's cloud credentials or connection fail, the gateway's warning was changed to end with the underlying cause.

In practice she watches the gateway's log for the expiry warning, since that is where it appears, and when an upstream fails she reads the end of the warning line for the reason.